Literal dialogue and an interaction flowchart are two optional aids for planning a customer support chatbot on Claude. Literal dialogue means writing the actual words of the ideal exchange, which gives a developer a sense of the tone, response length and level of detail Claude should have. The flowchart shows possible inflection points in the conversation, where the path changes depending on user requests; Anthropic notes that customers sometimes find this visualization helpful.